A technology reporter noticed two Anthropic events with nearly the same name and needed one sentence for her readers on how they differ.

Anthropic drew the line in its own words: "Code with Claude is where you hear what's new. Extended is where you see it in the wild." Code with Claude is the event designed for software developers, engineers and technical leaders who are building with AI. Code with Claude: Extended, scheduled in Tokyo for 11 June 2026, was a second event just for independent developers and early-stage founders. Its program gave the reporter examples for the phrase "in the wild." Founders from startups built on Claude were billed to walk through their bets, builders were to show working demos and real code, and Anthropic's Applied AI team was to run laptops-open workshops.